**Will Anthropic get in touch after I finish an interview, or is that the end of it?**

You might hear from them. After an Anthropic Interviewer session completed on or after September 29, 2026, Anthropic may contact you for two reasons. One is your transcript itself. The other is to share published findings or insights from research interviews in which you participated. Contact is a possibility and not a promise, so some participants may not receive a follow-up. Anthropic Interviewer is the research survey tool that runs on Anthropic's consumer products, such as Claude Free, Pro, and Max.